**Q: Can I report a p99 improvement for our Claude agent? Our eval has 40 tasks and the p99 figure dropped after my change.**

You can mention it, but only as a hint. The p99 latency describes the slowest 1 in 100 requests, and measuring it reliably takes many tasks. A few dozen tasks, like your 40, are too few to establish that the tail really moved. If p99 is the wait you care about, keep it as your metric and be explicit about what this sample can and can't show. When the difference between the current setup and the change falls inside the noise, "can't tell" is the honest result to report for a Claude API latency test.